An office manager at a dental practice has a cluttered library of saved phone calls. She asks a contractor for a tool that can change whether a call gets removed automatically, change its status, and erase calls outright.

The contractor can look up the permissions in `granular-scopes.md`, the Zoom plugin for Claude's list of granular OAuth scopes, meaning the permission strings tied to each Zoom API endpoint. Two of the three jobs share a scope: the Zoom Phone endpoints "Update Auto Delete Field" and "Update Recording Status" both use `phone:update:call_recording`. Erasing needs another one, since "Delete a call recording" uses `phone:delete:call_recording`.

```
phone:update:call_recording
phone:delete:call_recording
```

Each of the two is listed unsuffixed, as shown, and also with `:admin` and with `:master`, such as `phone:delete:call_recording:admin`.